Whichever identity makes the calls to Claude on Google Cloud's Agent Platform has to be authorized through IAM. For Claude Models on Google Cloud (Google managed), that means granting a role such as Agent Platform User (`roles/aiplatform.user`). The requirement is on the permission: the role that is chosen must contain `aiplatform.endpoints.predict`.